A help desk technician at a publisher collected odd tickets after the company chose Block unmanaged apps in the Mobile app restriction setting (Team and Enterprise plans): a notification on a blocked phone, an artifact that opened in Claude for iOS, and a blocked computer running Android.

All three match current limitations of the setting:

- Blocked apps may still show some notifications, such as those sent before the restriction, product updates from Anthropic (not in Claude Duet), and ones from users' other accounts or organizations.
- Mobile browsers may still show notifications, including short previews of Claude's responses.
- Dictation and read aloud may occasionally work in blocked apps, including Claude Duet.
- With Block unmanaged apps, some web content inside Claude for iOS, such as artifacts, may still open.
- Computers that run Android are treated as mobile devices.

She can answer those tickets by explaining that this behavior is known.